**Snapshot tests on the advisor's wording**

*My plan is to assert on what the advisor says in integration tests. Candidates are Sonnet 5.5, Fable 5.1 and Opus 5. Any catch?*

All three hide their advice. With the Claude API advisor tool (beta), these advisor models return encrypted output: Claude Opus 5.6, Opus 5.5, Opus 5, Fable 5.2, Mythos 5.2, Fable 5.1, Mythos 5.1, Fable 5, Mythos 5, Sonnet 5.6, Sonnet 5.5 and Haiku 5.5.

For each of them, the `content` of the `advisor_tool_result` block is an `advisor_redacted_result`. Its `encrypted_content` cannot be read by you; it can only be replayed, by appending the full `response.content` to `messages` on the next turn. A test that reads `.text` without first checking the `content` type gets nothing back, so assert on the `content` type instead.